Explaining, designing, auditing, changing, publishing and measuring GoHighLevel workflows, tracing one contact through them, and working in the rest of GoHighLevel are eight separate jobs, and each has its own skill. In that order the skills are explain-automations, design-automation, audit-automation, change-automation, publish-automation, check-automation-results, trace-contact and more-gohighlevel-tools. All eight come with the Workflow Builder for GoHighLevel plugin listed in the Claude marketplace.